A key that serves you while iterating is not what a released app relies on. During development without App Attest, which is the situation in the Simulator because App Attest doesn't work there, a Swift app reaches Claude with a Developer API key from the Claude Console, limited in scope to a single workspace. At release, the app moves to App Attest or to a proxy on a back end you operate. This split applies to Claude for Foundation Models, the beta package for Apple's Foundation Models framework.